**From Searching to Acting: Write Tools in Claude's Microsoft 365 Connector**

Claude's Microsoft 365 connector links Claude to a user's Microsoft 365 services. Before write tools were added, the connector could read and search: Claude could look things up, but it could not change them. According to Anthropic's changelog on claude.com, the connector can now write as well. The capabilities that make changes are called write tools, and the feature is for Team and Enterprise accounts.

Writing depends on a condition. Claude takes actions in Microsoft 365 only when write tools have been turned on. Once they are on, the available actions fall into two broad areas.

The first area is mail and scheduling. Claude can draft email, send it, and organize it. It can manage events on the user's calendar, and it can change mailbox settings.

The second area is files. In both OneDrive and SharePoint, Claude can create a new file or update one that already exists.

The difference between reading and writing shows up in ordinary requests. Asking Claude to find a document in SharePoint is a search. Asking Claude to revise that document is an update to a file, which calls for write tools. In the same way, locating an email is a lookup, while sending a reply to it is an action that Claude can take through the Microsoft 365 connector only with write tools turned on.